**Where a local Cowork task's transcript, uploads, and outputs live**

The transcript of a Cowork task run locally in Claude Desktop, the files uploaded to it, and its outputs are stored together in a folder for that task alone. Under the HIPAA configuration these folders don't last indefinitely, because Claude Desktop removes them after the number of inactive days in `cleanupPeriodDays`. Folders belonging to Dispatch-created background sessions are left out of that cleanup and need manual deletion. All of them are found under `local-agent-mode-sessions` in the Claude Desktop data folder.